**Does `pause_turn` always come with a resumption token?**

*With Resumable Messages enabled on the Claude API, I treat `pause_turn` as proof that a token is waiting. A reviewer flagged that. Who's right?*

Your reviewer is. `pause_turn` is one of three stops at which the API can pause a turn and return a resumption token, the value you send back so that Claude continues. The other two are reaching `max_tokens` and reaching the server timeout. "Can" is the important word: none of these stops promises a token. Resumable Messages are a beta feature intended for long responses, and a short response might get none. Look at `stop_details.resumption` before you resume. A paused response with a token shows the type `available` there.